Where should saved copies of your files live when Claude has edit access to a project? They belong in a directory outside every directory that Claude can edit. Your application creates each copy before it lets an edit go ahead, with particular care for production code and other important files. Copying first and storing the copies out of reach make up the backup practice for `str_replace_based_edit_tool`, the Claude API's text editor tool.